To stop a property-maintenance agent from losing the thread, its developer has Claude write a "notes to self" paragraph after each tenant message and pastes it into the next request. The agent checks work orders and contractor calendars with tools, and conversations run for many turns.

Claude Platform offers a more direct route. A tool-using agent can carry its reasoning across a conversation, and the inventory agent in Anthropic's example "Build an agent that thinks across tool calls" keeps its reasoning from one turn to the next.

The method is to store the thinking blocks from each response and send them back unchanged. Doing so is required during a tool loop. In other turns it is recommended, because the models that keep earlier blocks use that reasoning. If the conversation moves to another model, the Claude API drops any block that model can't read and doesn't bill it.